# Troubleshooting: a non-GitHub repository in a Claude Code self-hosted environment

These checks apply to Claude Code self-hosted environments, in public beta on Team and Enterprise plans, where runners in your network execute cloud sessions. For a git host other than GitHub, you launch the session from a local checkout while signed in to claude.ai, passing the environment's `ccpool_...` ID:

```bash
claude -p "Fix the login bug" --environment ccpool_abc123 --output-format json
```

Success is one line of JSON that starts with `{"ok":true`. The branches that sessions push are then reviewed and merged on your git host.

## The command fails with `requires a git source, but no GitHub remote was detected`

The checkout's `origin` remote doesn't fit the expected shape. Look at two parts of it:

- **Host:** only a domain name such as `git.example.com`, or an SSH alias for one, is accepted. Aliases work from Claude Code v2.1.329 onward.
- **Path:** it must be `<owner>/<name>`. A repository at `group/subgroup/name` doesn't pass.

## The runner can't get the code

Work through the prerequisites:

- The runner has credentials for `https://<host>/<owner>/<name>`, the address it clones, and they work without prompting.
- The network lets the runner reach the git host.
- The Anthropic git proxy is turned off on the environment's runners.
- The branch you are on exists on the git host. The runner clones that branch, so push it first.

## The hostname is wrong for the runner's network

Under split-horizon DNS, Anthropic uses an external name for your git host while runners must use an internal one. Add `--git-host-rewrite <from>=<to>` to the runner command. If you also use `--git-ssh-rewrite` to clone over SSH, give it the internal name, because the host is rewritten before the SSH rule applies:

```text
--git-host-rewrite git.example.com=git.internal.example.com
--git-ssh-rewrite git.internal.example.com
```